A single `user` message carries all the tool results when one Claude API response requests several tools. The application handles every call before continuing and sends the results back together. Async tools add a variation: a slow call is represented in that message by a running result, and the call's outcome follows in a later message.